Going from an idea to a deployed app, with ideating, building and shipping handled in one motion, is the outcome that one Claude Marketplace listing credits to a native connection with Claude.ai. The product with that connection is Lovable, a software creation platform for full-stack apps and websites. The claim about moving from idea to deployment in a single motion is made by Lovable's listing.